A prompt-cache probe is a scratch script that sends one Claude API request twice, byte-identical, and it has a single pass/fail rule. The script exits with a non-zero status if `cache_read_input_tokens` on the second request is zero. A zero in that field means the repeated request read nothing from the prompt cache. The rule looks at the second request only, although the probe prints usage for both.